**What does Anthropic claim about getting results sooner on a Claude Code modernization project, and do partners play any part?**

Anthropic frames this as time-to-value, meaning how soon a project starts paying off. Under "Proven methodologies" on its code modernization page, the company says its Claude Code offering accelerates time-to-value with proven approaches in three areas: modernization, refactoring and mitigating technical debt. Partners do have a role in Anthropic's account. It says its ecosystem partners help provide comprehensive solutions that accelerate time-to-value further, in addition to what Claude Code contributes across the stages of a modernization effort.